**Building a valid result for MCP `prompts/list`**

An array of `Prompt` objects under `prompts` is not enough for a Model Context Protocol (MCP) server answering `prompts/list` under specification 2026-07-28. The result also needs a `resultType` string, a numeric `ttlMs`, and a `cacheScope` set to either `"public"` or `"private"`. A server can leave out the `nextCursor` string and the `_meta` field (typed `ResultMetaObject`), and it can add further keys of its own. The type that defines this shape is `ListPromptsResult`.

```json
{
  "resultType": "complete",
  "prompts": [{ "name": "code_review" }],
  "ttlMs": 600000,
  "cacheScope": "public"
}
```